Web scalability favors one architecture over the other for routing support tickets with Claude. A service that is triggered by webhook events from the ticketing system has the advantage in web scalability over code that retrieves tickets at scheduled times. A team that ranks scalability highly therefore has a reason to choose the webhook-triggered design, which is called push-based integration, over the scheduled pull-based one.